Two founders of a young startup can write their product's code, but neither wants to spend evenings configuring servers, wiring up networks or planning for traffic spikes. They ask whether one provider could take all of that off their hands.

Railway presents itself as that kind of provider. In its Claude Marketplace listing, Railway calls itself "the all-in-one intelligent cloud provider for developers." The arrangement it describes is simple: the developer brings code or picks a template, and Railway then builds, deploys, networks and scales it. Railway says this happens on infrastructure that it runs itself. The stated reason is a division of labor, in which Railway concentrates on the infrastructure so that the developer can concentrate on building. For the two founders, the steps would be to hand Railway their code or choose a template as a starting point.